Human authors get new PRs, while Claude's own PRs receive direct pushes. That branch management rule is one stage in a flow that first analyzes the pull request or issue, its comments and its code changes, next produces either an answer or an implementation, and posts an update at each step. The flow describes what Claude Code Action (anthropics/claude-code-action) does after a trigger is detected.